Separate AnnData objects are the second input option for MultiVI, the joint RNA and ATAC-seq model, in the scvi-tools skill of Anthropic's bio-research plugin; MuData is the recommended first option. The RNA and ATAC files are each loaded with `sc.read_h5ad`. Both objects must contain the same cells in the same order, so their `obs_names` are intersected into `common_cells` and each object is subset to that list.

```python
import scanpy as sc

adata_rna = sc.read_h5ad("rna.h5ad")
adata_atac = sc.read_h5ad("atac.h5ad")

common_cells = adata_rna.obs_names.intersection(adata_atac.obs_names)
adata_rna = adata_rna[common_cells].copy()
adata_atac = adata_atac[common_cells].copy()
```